A little over half the cost, with a pass rate equal to or slightly above that of running every task at the higher effort level: Anthropic measured that on coding with the Claude API, and the total includes the cheap attempts that failed. The result depends on having something that can tell when a task went wrong, for example a test suite, checker or validator. Given that signal, start all tasks with `output_config.effort` set low, on a model that supports effort, and escalate only the failed ones. This pattern is known as re-running failures at higher effort.